Noor's test suite calls the Claude API with her company's own Claude Console key. It passes on her laptop but gets a 403 inside a Claude Code session behind the self-hosted Agent Proxy.

Sessions run in the claude.ai organization, so a Console key counts as another organization's. The claude.ai setting that allows such keys doesn't apply behind the proxy. The fix is `SELF_HOSTED_AGENT_PROXY_EXTRA_ALLOWED_ORG_IDS`, which has no default and holds comma-separated IDs of other Anthropic organizations whose API keys programs in sessions can use.

```bash
export SELF_HOSTED_AGENT_PROXY_EXTRA_ALLOWED_ORG_IDS=<console-org-uuid>
```

Her administrator copies the full UUID from platform.claude.com/settings/organization, sets it on every copy of the proxy, and restarts. Only organizations you control belong in the list, because every session behind the proxy can send data to a listed organization. Some calls can still fail; a program that needs them should run outside the session.